**Q: Google says 4.3, Yelp says 4.0. Will the review-reputation skill in Anthropic's Small Business plugin give me one overall score?**

It won't. The skill tells Claude to report each platform's rating on its own, with its review count, and not to average them. Google and Yelp describe different populations of reviewers, so a blended figure is a number that exists nowhere, and an owner may repeat it to a customer or put it on a truck. The skill's gotchas file shows the preferred format:

> Google: 4.3 (34 reviews), down from 4.6 last quarter.
> Yelp: 4.0 (11 visible). Different reviewer pools — not averaged.